Marisol directs a small animal rescue and already uses Claude to draft her newsletters. She wonders whether the same chat window could tell her something about the money coming in, since her organization collects its gifts through Fundraise Up. A listing in the plugins area of the Claude marketplace addresses this. It is called Fundraise Up for Organizations, and its page carries an "Add to Claude" button, which opens in a new tab. The tagline on the listing reads "Turn your fundraising data into actionable insights, right in your AI chat." Marisol can find the page at claude.com/marketplace/plugins/fundraise-up-for-organizations and use that button to add it to Claude.